The Claude Enterprise Analytics API can leave out some spend for skills that Anthropic didn't make. As a result, some of the skill spend figures it reports can be lower. Anthropic gave this warning in its Nov 20, 2026 changelog announcement of the API's session-counting change for Chat and Cowork unified, alongside the possible shifts in session, message and chat counts.